The `resources` array (`Resources` in C# and Go) on session creation mounts uploaded files into the sandbox of a Claude Managed Agents session, a beta feature. Each file entry gives a `type` of `"file"`, the `file_id` from the Files API upload, and optionally a `mount_path`. In Python:

```python
session = client.beta.sessions.create(
    agent=agent.id,
    environment_id=environment.id,
    resources=[
        {
            "type": "file",
            "file_id": file.id,
            "mount_path": "/data.csv",
        },
    ],
)
```